Tomás builds software for a Zoom partner whose sales staff want to register deals and send quotes from their own system instead of retyping them. The classic OAuth scopes reference in the Zoom plugin for Claude (Anthropic's knowledge-work-plugins repository) lists `zoom_commerce:write:admin` under ZoomCommerce, described as "Zoom Commerce API write access for account admin". A scope is a named permission an app requests, and this one covers creating an end customer account, adding contacts to an existing end customer or the partner's own account, and creating and updating deal registrations. It also covers creating and updating subscription quotes, submitting a quote for provisioning, creating subscription orders, previewing delta metrics and subscriptions in an order or quote, and uploading a PDF attachment for a deal registration or quote.